An administrator at a retail chain is puzzled. Traces from the customer support workspace are arriving in two monitoring tools, and she assumed that each workspace had exactly one place to send them.

The Claude API's telemetry destinations work differently. A telemetry destination is an OpenTelemetry OTLP/HTTP endpoint that receives exported spans, and it belongs to the organization. Each destination covers some set of workspaces, and a workspace's spans go to every enabled destination that covers it. Two enabled destinations that both cover the support workspace will therefore both receive its spans.

To confirm, she can call `GET /v1/organizations/telemetry_destinations/{destination_id}` once for each destination's `tdst_...` ID and compare two fields in the responses. `state` shows whether the destination is enabled, as in `{"type": "enabled"}`, and `workspaces` shows its coverage, as in `{"type": "all"}`.